**URL rules for MCP link elicitation in Claude**

A link elicitation is a Model Context Protocol (MCP) request that asks the person using Claude to open a URL in their browser. On specification version 2026-07-28, the address must use `https`, carry no user name or password, and have an ASCII host name with no label that starts with `xn--`. It shouldn't point to an Anthropic site: in a chat conversation, Claude refuses links to claude.ai, claude.com, and some other Anthropic sites. Chat conversations show the URL before the person opens it. When Claude refuses a link there, the person can decline but not continue.